A developer in a Claude Console organization who wants to see where the money goes should break down cost by workspace, using the Usage and Cost Analytics API. Grouping by claude.ai project or by a project's tag (a label such as `cost_code`) isn't an option there. That breakdown is the beta feature for reports by project and project tag, and it is restricted to Claude Enterprise organizations.